**Q: How does the RevenueCat plugin for Claude Code actually talk to my account? And what can it touch?**

The plugin connects to the RevenueCat MCP server, and it makes that connection via OAuth. According to the plugin's Claude marketplace listing, this gives you full control over six kinds of RevenueCat objects: projects, apps, products, entitlements, offerings, and webhooks. The listing says you get that control without leaving your development workflow, since you manage the in-app purchase backend from Claude Code itself. A simple first prompt is the `/rc:status` slash command, which shows your project overview with counts and health indicators for apps, products, entitlements, and offerings.